**Q: Do we have to rename our issuer before federating with Claude Platform? It's `https://idp.corp.internal:8443`, and changing it would touch dozens of services.**

You can keep it. Workload Identity Federation applies its URL constraints only to URLs that Anthropic connects to. Anthropic never fetches `issuer_url` under these JSON Web Key Set (JWKS) configurations:

- `inline` mode
- `explicit_url` mode
- `discovery` mode with `jwks.discovery_base` set

In those cases `issuer_url` is only compared as a string with the JWT `iss` claim, so an internal hostname or non-standard port is allowed. The two values must be exactly equal, including scheme and trailing slashes. A `jwks.url` or `jwks.discovery_base` that Anthropic connects to still needs `https`, port `443` and a public DNS hostname.